Tier 1 SDKs for the Model Context Protocol (MCP), a tier defined by SEP-1730, have a marking duty under SEP-2596 (created 2026-04-17, Final). Once the revision in which a feature becomes Deprecated is released as Current, they MUST mark the corresponding API surface deprecated in their next release, using the language's native mechanism. Examples are `@Deprecated` in Java, `[Obsolete]` in .NET, `@deprecated` JSDoc in TypeScript, and the `Deprecated:` doc convention in Go. Where the mechanism permits, the marker references the deprecation SEP and the earliest removal date.